**Q: I'm a new Claude Enterprise admin. My boss wants to know whether people are using their seats, and our IT lead wants to see who changed a setting. Is that one report?**

Those questions go to two different tools. For your boss, use the usage analytics dashboard, which tracks adoption, usage patterns, and seat utilization. For your IT lead, use the audit logs, which track user activity, conversation events, and admin changes. A simple way to keep them apart: usage analytics in Claude Enterprise describes how much and how widely Claude is being used, while audit logs record events, including changes that administrators make.